The Claude Opus 4.6 System Card and the Claude Sonnet 4.6 System Card are separate documents even though the two models carry the same version number. The first is at https://www.anthropic.com/claude-opus-4-6-system-card and the second at https://www.anthropic.com/claude-sonnet-4-6-system-card. Two higher-numbered Opus versions have system cards too, each with detailed documentation of its model: Claude Opus 4.7 at https://www.anthropic.com/claude-opus-4-7-system-card and Claude Opus 4.8 at https://www.anthropic.com/claude-opus-4-8-system-card.